`unauthorized_client` is an error that the Linked billing code exchange at `auth.claude.com` can return. It usually points to your app's setup, and there are three common causes. The app may have no operator service account, it may have no default workspace, or its workspace may be archived. An operator service account and a default workspace are both prerequisites for an app that uses Linked billing, which is a beta feature of Claude Platform OAuth.